# How to time and place a conformance scenario for an MCP proposal

These steps are for the author of a Model Context Protocol (MCP) Standards Track SEP that changes observable protocol behavior. They follow SEP-2484 (created 2026-03-27) as it was accepted. A conformance scenario is a TypeScript test that expresses a SEP's normative requirements as executable checks.

1. **Consider drafting before Core Maintainer review.** An early scenario is encouraged and never mandatory. It pays off most when the behavioral requirements are complex, because writing checks forces exact MUST and MUST NOT wording and exposes edge cases that prose skips. A small SEP may not justify the effort, and the test for a rejected SEP is wasted.

2. **Know the real deadline.** The scenario is required for the move from `Accepted` to `Final`. Reaching `Accepted` needs no test, since Core Maintainers have not yet agreed that the feature belongs in the specification. The hard requirement sits beside the reference implementation requirement, at the point where consensus exists and implementation is what remains.

3. **Read existing tagged scenarios.** SEP-2484 pointed to `ElicitationEnumsScenario` for SEP-1330, `ServerSSEPollingScenario` for SEP-1699, `ElicitationDefaultsScenario` for SEP-1034 and `JsonSchema2020_12Scenario` for SEP-1613.

4. **Scaffold the scenario.** SEP-2484 specified this tool, which was to be added to the conformance repository before SEP-2484 itself became `Final`:

```bash
npx @modelcontextprotocol/conformance new-scenario --sep <number>
```

5. **Merge it in the conformance repository.** The scenario goes through that repository's normal pull request review. Requiring tests inside the SEP's own pull request was considered and rejected, because it would tie together two independent review processes that have different maintainers and different CI.